**Worked example: reading a Create User Profile response (Claude API)**

A request to `POST /v1/user_profiles`, sent without a beta header, supplied a `name`, empty `metadata` and five of the `external_user_details` fields. The 200 response was:

```json
{
  "id": "uprof_011CZkZCu8hGbp5mYRQgUmz9",
  "access_type": "application",
  "created_at": "2026-03-15T10:00:00Z",
  "enforcement_actions": [],
  "enforcement_status": "unrestricted",
  "external_user_details": {
    "account_status": "active",
    "country": "US",
    "email_hash": null,
    "entity_type": "business",
    "name_hash": null,
    "onboarded_at": "2024-11-02T08:15:00Z",
    "reference_id": "user_12345"
  },
  "metadata": {},
  "name": "Example User",
  "programs": {
    "cyber": {
      "requirements": null,
      "status": "active",
      "tiers": {
        "a": { "status": "inactive" },
        "b": { "status": "inactive" },
        "c": { "status": "inactive" }
      }
    },
    "efs": null
  },
  "type": "user_profile",
  "updated_at": "2026-03-15T10:00:00Z"
}
```

The object identifies itself with `"type": "user_profile"` and has ten more fields: `id`, `access_type`, `created_at`, `updated_at`, `enforcement_actions`, `enforcement_status`, `external_user_details`, `metadata`, `name` and `programs`.

Some values were never in the request. No `access_type` was sent, so the default `application` applies, and it marks the profile as an individual end-user of the platform's product. `email_hash` and `name_hash` were omitted too, yet both keys appear as `null`, because `external_user_details` always lists every field.

This new profile is `unrestricted`, has no enforcement actions, and shows the same timestamp for creation and last modification.

The `programs` object needs the most care. `cyber` is the Cyber Verification Program, and here its status is `active` although tiers `a`, `b` and `c` are all `inactive` and `requirements` is `null`. That combination describes a profile holding only the program's access to earlier models, which is not a tier. To learn whether a given tier applies, read that tier's own `status`. `efs` (Enterprise Frontier Safeguards) is `null` here. Under the `user-profiles-2026-09-04` and earlier beta headers, `programs` is absent and `trust_grants` is served instead.